After a few weeks with the merged setup, the owner of a translation agency on the Claude Team plan decides to go back to separate chat and Cowork for a while. She asks whether those weeks will be re-sorted in her reports.

They won't be. An owner turns off the new unified Claude experience in Organization settings > Capabilities by switching off Chat and Cowork unified. Usage recorded while it was on keeps the Chat and Cowork unified label, and new usage goes back to being reported under Chat and under Cowork. Her history will show the unified line for those weeks and the two older lines afterward. The step back is temporary: on February 1, 2027, the separate chat and Cowork experience ends and the organization moves to unified Claude, a date that doesn't apply to organizations with zero data retention.